An LLM gateway is the tool for three controls over Claude Code in the terminal when an organization manages it from the Enterprise Admin Console: enforcing budgets, enforcing rate limits, and logging each model request. A gateway can be chosen through the **Inference provider** field on the console's **Connection** page, which sends Claude Code's model requests to that gateway.